# Who Does What in a Zoom CoBrowse SDK Integration

Developers working with the Zoom CoBrowse SDK sometimes build an "agent creates session" endpoint and then find that the customer flow seems to be what starts the share and generates the PIN. The "Common Issues" troubleshooting file in the cobrowse-sdk skill of the Zoom plugin, a partner-built Claude plugin, addresses this confusion by dividing the work as follows.

| Party | Responsibility according to the guide |
|---|---|
| Customer | The start/share action creates the shareable context, meaning the PIN and session. |
| Agent | The agent joins afterward, using that PIN/session info. |
| Your server | Its duties stay narrow: token minting, optional auditing, and routing. |
| SDK | It already owns the "session creation" semantics. |

The comparison between the last two rows carries the main warning. A server should avoid inventing session creation semantics of its own, since the SDK already has them.

A similar ranking applies to the PIN that passes from customer to agent. The value delivered by the SDK event `session.on("pincode_updated")` is the one to treat as the authoritative support PIN for agent entry.

The guide's four quick diagnostics can be read against this division. Confirming that the SDK script or package is loaded concerns the SDK itself. Two checks concern tokens: verifying that the server generates role-specific JWTs (JSON Web Tokens), and validating token expiry and clock skew (a mismatch between system clocks). The remaining check, confirming the session PIN flow, covers the handoff between customer and agent.